**Letting the estimator see which path actually ran**

An estimator needs to know whether a prior part's geometry was really reused or whether the model was built fresh from the drawing. For that reason the `rfq-to-quote` skill in Claude for Manufacturing puts the change of route, with its reason, at the top of `questions_for_estimator`, and states it in a single line that mentions both paths. The estimate itself reads `geometry_path: C2`, `origin: built_from_drawing` and `base_model_ref: null`. This is how the skill reports a line that began as Path B, adapting another part's model, and fell back to C2.